**Interactive connectors in Claude conversations**

A connector links Claude to an outside tool or data source. Some connectors go beyond text responses and open a live app inside the chat, such as a dashboard, a task board, or a design tool. These are called interactive connectors.

They appear in two ways. An *inline card* is a compact component embedded in the conversation, and it shows a summary, a confirmation, or a quick action. *Fullscreen view* is an immersive interface for complex interactions like data visualizations or document editing. Fullscreen view does not end the chat: the conversation composer remains available, so the user can keep talking with Claude while the interface is open.

The user works with these interfaces directly. In a dashboard they can filter data, on a task board they can check off tasks, and in other apps they can adjust settings, all without leaving the conversation.

Actions taken inside the interface use the same permissions that the user granted when connecting the tool. Checking off an item on a task board, for example, runs under the access approved at connection time.

Organizations have a control for this feature. On Team and Enterprise plans, owners can go to Organization settings > Connectors and disable specific tool calls that render interactive connectors.